**How to go from brief to code under the frontend-design skill**

The frontend-design skill, part of the frontend-design plugin in the anthropics/claude-plugins-official repository, gives Claude an order of work for interface design. These are the steps.

1. **Settle the subject.** If the brief does not say what the product or subject matter is, put forward one concrete subject, an audience and a primary job for the design, and confirm with the client before designing. Treat remembered client preferences or context as a hint. The subject's industry, subject matter, materials and vernacular are what later choices draw on.

2. **Pass one: write a short design plan.** The plan is a compact token system, meaning a brief set of design decisions in four parts. Color is the core base palette, given as 4–6 named hex values. Type lists the typefaces and their roles. Layout is a concept explored through one-sentence prose descriptions and ASCII wireframes, with guidance on whether content is left aligned, center aligned or justified. Principles state what makes the page unique.

3. **Pass two: review the plan against the brief.** Work through a similar prompt and see whether it leads somewhere similar. Any part that reads like the generic default for a comparable page gets revised, and the revision comes with a statement of what changed and why.

4. **Write code only after that.** Coding starts once the plan's relative uniqueness is confirmed, and it follows the revised plan.

5. **Watch CSS specificity while coding.** Specificity is what decides which CSS rule wins when several apply to one element. The skill warns that classes which cancel each other out are easy to generate, and gives selectors like `.section` and `.cta` as its example. Padding and margin between sections are where this often happens.